Only connections to Anthropic pass through a forward proxy in a Claude Enterprise MCP tunnel deployment, which is why no `NO_PROXY` list is required. Two components of the Helm install need the proxy's address, written with `http://` at the front, and `HTTP_PROXY` must stay unset.

```yaml
setup:
  extraEnv:
    - {name: HTTPS_PROXY, value: "http://proxy.example.corp:3128"}
tunnel:
  client:
    extraEnv:
      - {name: HTTPS_PROXY, value: "http://proxy.example.corp:3128"}
```

Add `client` beneath the `tunnel` key that `values.yaml` already has. The setup component gets `HTTPS_PROXY` from `setup.extraEnv`, and the tunnel client gets it from `tunnel.client.extraEnv`.